An agent that rebuilds a team dashboard overnight may be harmless to run twice, but one that posts a daily summary to a channel might not be. Scheduled deployments in Claude Managed Agents (beta) follow the local wall clock, which drops a time on spring-forward day (no trigger) and repeats one on fall-back day (two triggers). Where a missed or duplicate execution is unacceptable, two choices avoid the problem: UTC, or a time outside 1–3 AM local.